**Do the small businesses furthest along with Claude take people out of the process entirely?**

No. Lina Ochman of Anthropic observed in her September 10, 2026 article on the Claude SMB Tour that the owners furthest along in AI adoption deliberately keep a person in the driver's seat. At KBSO Consulting, a women-led, 40-person engineering firm in Indianapolis, new hires review every Claude-generated summary as on-the-job training. A husband-and-wife branding agency in New Jersey automated its whole proposal-to-contract flow but kept a human "send" on every prospecting email. HireEffect, a 20-person back-office firm in Dallas that handles clients' payroll data, built PII (personally identifiable information) redaction and a registry of every Claude workflow before rolling it out to staff.